A math tutor's worksheets are images with each question printed beside its diagram. She has been retyping every question before sending the picture to Claude, which doubles her work.

Visual prompting can remove that step: the prompt is placed inside the image itself. In the Claude Cookbook vision best-practices notebook (May 8, 2024, with code set to `claude-opus-5-5`), a circle with a question written on it was sent with no text block. Claude answered the question, giving an area of 144π square units for a radius of 12. With the Anthropic Python SDK, the user message holds only the image:

```python
message_list = [
    {
        "role": "user",
        "content": [
            {
                "type": "image",
                "source": {"type": "base64", "media_type": "image/png", "data": base64_string},
            },
        ],
    }
]
```

`base64_string` is the .png file encoded as base64 text. The question does need to appear in the picture; an image without one drew only a description.